**Q: My teammate's Claude Code error told her to check status.claude.com, but mine pointed somewhere else. Same 500 error, so why the difference?**

The two of you probably connect through different providers. In Claude Code's `API Error: 500 Internal server error` and `API Error: Repeated 529 Overloaded errors` messages, the trailing sentence names where to check service health, and it depends on your configuration:

- On the Anthropic API, it names status.claude.com.
- On Amazon Bedrock, Google Cloud's Agent Platform, or Microsoft Foundry, it names that provider's service status.
- With a custom `ANTHROPIC_BASE_URL`, it names the gateway host.

Check whichever place your own message names.